Diego's meal-planning app sends a user's consent answer, gets an event back, and shows "Confirmed." Sometimes the agent's tool had failed anyway. He tried checking the timestamp in the reply, but it is always empty.

Claude Managed Agents on Amazon Bedrock (beta API) reports a `user.mcp_elicitation_response`, the answer to an MCP server's request for a person to act, in two places. The response to the send-events request holds this event for every answer, even one the service did not apply. Its `processed_at` stays null until the answer is applied, so it is always null there.

The event list holds only the answer that the service applied, and Diego should check it with List Events:

```
GET /anthropic/v1/sessions/{session_id}/events?types[]=user.mcp_elicitation_response
```

This filter fails with a 400 error if the service does not support MCP elicitation. An applied `accept` also does not show that the consent succeeded.